Claude enterprise search results are permission-aware. In the "Ask Your Org" project on Team and Enterprise plans, this means each user sees only the data they have permission to access in each connected system, such as Slack or SharePoint. Although the project is available across the organization, members do not all see the same search results.